A corporate development analyst has been asked how her company stacks up against six rivals on growth, profitability and valuation. Her homemade approach is a spreadsheet filled from two different data services, and keeping the columns lined up is a constant struggle.

Benchmarking is a common use case for Claude for Financial Services. It compares performance and valuation metrics across competitors using data from multiple providers. The analyst can name the peer group and the metrics in natural language, and Claude draws on the connected providers and responds with source citations. Those providers, such as Daloopa and S&P Global, are reached through Model Context Protocol (MCP) connectors that link Claude to them directly. Her company needs Claude for Financial Services and valid licenses for each provider whose data goes into the comparison.